**Q: If a file ID in my message points to an upload that's past its expiry, does the Claude API just skip the document and answer the rest?**

No, the message fails. Once a Files API file has expired, a message that references it doesn't go through. In the Anthropic C# SDK, that covers a `client.Messages.Create` call containing a block such as this one, where `meta` is the `FileMetadata` of an expired upload:

```csharp
new DocumentBlockParam { Source = new FileDocumentSource { FileID = meta.ID } },
```

The lifetime comes from `ExpiresInSeconds` at upload and can't be changed afterwards. `FileMetadata.ExpiresAt` shows when a file expires, and it is `null` for a file with no expiry when you use `client.Files` without a beta header (SDK 12.41.0 or later).